A user who withholds a scope of access keeps the matching tool out of reach, because a tool whose scope was not granted is never offered. Scopes are granted during OAuth authorisation, which asks for consent scope by scope and which every connection passes through. These are the access rules that the SuperBooks listing gives for the SuperBooks connector, which lets Claude work on a user's bookkeeping account.